**I want a go/no-go gate in our pipeline for MCP tunnel releases. What's the pass condition?**

Pass on exactly three `Verified` lines. The cosign check (cosign 3 or later) for a Claude Enterprise MCP tunnel release loops over the Helm chart, the `tunnel-gateway` image, and the `tunnel-client` image. It prints one `Verified` line for each artifact whose signature and provenance both check out.

With three lines, deploy by the same digests that you just verified. If you use a private registry, copy the release to it at that point. With fewer than three lines, the gate stays closed: don't deploy the release, and look up the fix in the "Verification fails" troubleshooting guidance. The digests come from the MCP tunnel releases page.